# Design note: how MCP distributes authority

SEP-2148, the MCP Contributor Ladder (Process type, created 2026-01-15, Final status), pairs broad delegation with a narrow top role for the Model Context Protocol project.

**Most decisions stay low.** The governing principle is that each decision is made at the lowest appropriate level. The stated reasons are speed and preserving the limited bandwidth of Core Maintainers for cross-cutting concerns. A role-holder in doubt decides and documents the decision. Escalation is reserved for being blocked, for project-wide implications, and for cases where process explicitly demands it.

**Three tiers of intervention.** Maintainers, Working Group Leads and Interest Group Facilitators make day-to-day decisions within their scope. Core Maintainers become involved when something is escalated, when an issue cuts across areas, or when their involvement is required, as with spec changes and the approval of Maintainers. The Lead Maintainer intervenes in just two situations: a contested governance decision, or a failure of the Core Maintainers to reach consensus.

**Wide powers at the top.** The Lead Maintainer has ultimate authority over direction and governance. This person holds a veto over any decision, can act alone where Core Maintainers need multiple approvals, and can appoint a successor. The role is a lifetime appointment reserved for project founders. It has no defined advancement path and is assumed only through succession when necessary.

**A fallback when the top is empty.** Should no Lead Maintainer remain, the Core Maintainers have 30 days to appoint one by majority vote. Until the new Lead Maintainer is appointed, the project runs on a two-thirds vote of Core Maintainers.